**I'm new to this. My assumption is that a dashboard from Claude is a one-time snapshot, so I'd have to ask again every time our numbers move. Is that how Claude Dashboards works?**

No. With Claude Dashboards, announced in beta by Anthropic on October 8, 2026, Claude builds the dashboard and then keeps it current as the data changes. Your part is to ask a question in plain language, for instance about returns by store, and Claude turns that question into the dashboard. The feature connects to a data platform such as BigQuery or Databricks, and it works with other connectors such as Salesforce.